# How to Get from a Fresh tau2-bench Install to a First Run

These steps follow TAU_BENCH_SETUP.md, the setup guide of Anthropic's "Picking the Right Model" workshop. They assume that tau2-bench, Sierra's benchmark for agentic tool use, is cloned and installed with `pip install -e .`.

**1. Add the audio backport on Python 3.13.** That version removed `audioop` from the standard library, and without a replacement every `tau2 run` crashes with `ModuleNotFoundError: No module named 'audioop'`. Skip this step on Python 3.12.

```bash
pip install audioop-lts
```

**2. Create the environment file.**

```bash
cp .env.example .env
```

**3. Add the key.** Open `.env`, find the `ANTHROPIC_API_KEY=` line and put your real key in place of `<your_key_here>`. The workshop does not use the OpenAI, ElevenLabs, Deepgram or OpenRouter lines, so leave them alone. If Claude is doing the setup, the guide has it check first whether the variable is set, using a one-liner that prints only "set" or "missing". When it is set, Claude writes it into `.env` through a Python string replacement so the key stays out of the transcript. When it is missing, Claude asks you to edit the file and does not search shell profiles or credential stores.

**4. Name the models.** Calls go through LiteLLM, so a Claude model is written as `anthropic/claude-<id>`.

**5. Run the cheap one-task smoke test.**

```bash
tau2 run \
  --domain airline \
  --agent-llm anthropic/claude-haiku-4-5 \
  --user-llm anthropic/claude-haiku-4-5 \
  --num-tasks 1 \
  --num-trials 1
```

Allow 1-2 minutes. The terminal may stay quiet while the agent and the simulated user trade turns.